The owner of a cloud consultancy in Southeast Asia notices that firms in Japan and Korea can now sell Anthropic's AI to their clients. He asks whether the arrangement is limited to those two markets for good.

When Anthropic announced the reseller program for the Claude Partner Network, it said: "In the coming months, we'll add more partners and countries to the reseller program." The launch covered Japan and Korea with nine initial partners, and Anthropic planned growth in two directions, more partner firms and more countries.

The commitment was general and did not name the next markets, so the owner cannot conclude from it that his own country is included. What he can take from it is that Anthropic presented the two launch countries as a beginning for the program, in which resellers sell Claude and hold the commercial relationship with customers.